**Q: A red teamer moved to another project but still works here. I figured removal from the CVP workspace only matters when someone quits, so can it wait for our quarterly access review?**

It can't wait that long, and reassignment counts just as departure does. Under Red Team Access and Specialized Access in Anthropic's Cyber Verification Program (CVP), you must remove departed or reassigned Approved Users from the Granted Workspace within 3 business days. The Granted Workspace is the workspace your grant covers, and Approved Users are those who personally perform or directly supervise the approved work.

The same deadline applies to the person's workload identities, so remove those along with the user's own access.